**Adding a first image or a running tool result mid-thread**

An agent using async tools reports a `tool_result` with `status: "running"`, or follows up on such a call, or a user attaches the first image to an image-free conversation. On a message thread (Claude API beta header `message-threads-2026-08-12`), the server's stored conversation might not accept the addition. For the async results, include them when you replay the whole conversation in a new create request, since it takes any result an unthreaded request would. Later blocks of that kind can fail again, even right after the replay. The failure is a 404 coded `thread_not_found`.